Not every Claude API application gains from discovering tools on demand. Take a small assistant with four tools: it sits below the threshold of 10. A pipeline that needs its whole toolset on each request is another poor candidate, and so is one whose definitions add up to less than 100 tokens in total. For these, skip the tool search tool and use standard tool calling, where all definitions are in context from the start.